**New to evals here. I have 100 questions with reference answers. How can I grade my RAG system's replies without reading every one myself?**

Use a model as the grader, a technique called LLM-as-judge. The Claude Cookbook guide "Retrieval augmented generation" does this in the Python function `evaluate_end_to_end(answer_query_function, db, eval_data)`. For each item it produces an answer with your function, then asks Claude Sonnet 5.5 to compare that answer with the reference:

```python
query = item["question"]
correct_answer = item["correct_answer"]
generated_answer = answer_query_function(query, db)
```

After the last question it returns two things:

```python
accuracy = correct_answers / total_questions
return accuracy, results
```

`accuracy` is correct answers divided by total questions, and `results` lists true or false for each question. A full run takes time and may hit rate limits depending on your usage tier.